**Q: I asked the road trip planner for a trip, the event rail showed `model_overloaded_error`, and then the turn just ended with no answer. Is my setup broken, or should I simply try again?**

Trying again is one of the two recommended fixes. In the road trip planner, a Claude Managed Agents quickstart, a `session.error` of `model_overloaded_error` followed by a turn that ends with no reply means the API was overloaded and the session's retries ran out. The quickstart's debugging guide does not ask for any reprovisioning in this case. You can send the message again, or you can use the app's model picker to choose another model for the next trip.